**Senders on the AWS and Google Cloud platforms**

If you use Claude Models on Google Cloud (Anthropic managed) or Claude Platform on AWS, the recorded sender of a flagged message names the cloud caller. You read the caller's identifier from `subject` on either platform, and Google Cloud reads add the number of the project in `provider.project_number`. An AWS role session ARN in `subject` can contain a session name that the caller picked. In the beta Safety Cases API, this kind of sender is a `federated_actor`.